**Can I tie a per-session override to an older version of my agent in Claude Managed Agents, and what is allowed to be overridden?**

Yes. The `agent_with_overrides` object, which you pass as `agent` when creating a session in Claude Managed Agents (beta), carries the agent's `id` and an optional `version`. Supply `version` to build on that version, or leave it out to build on the agent's latest one. Five fields can be overridden, in any combination: `model`, `system`, `tools`, `mcp_servers` and `skills`. This Python example replaces the system prompt on top of version 1:

```python
session = client.beta.sessions.create(
    agent={
        "type": "agent_with_overrides",
        "id": agent.id,
        "version": 1,
        "system": "Answer in one short paragraph.",
    },
    environment_id=environment.id,
)
```

Some SDKs spell the names differently: Ruby uses `system_`, and Java and PHP use `mcpServers`.